Four to six behavioral questions and two to three follow-up probes per competency is the quantity that Anthropic's small-business plugin recommends for an interview guide. Above each set sit the competency's name and a one-sentence "What we're evaluating" statement of what good looks like. In the plugin's job-post-builder skill, this collection of headed question sets is named the Competency Question Bank.